Rafael works at a company that manages Claude Code centrally. He exported `CLAUDE_CODE_EFFORT_LEVEL=auto` so the API's default effort level would apply, yet `/effort status` on his v2.1.320 install answers `Effort level: auto (currently medium)`.

Output of the form `Effort level: auto (currently <level>)` means Claude Code is still sending a level. To send none, any cap on effort has to be lifted, and there are two kinds to look for:

* **The `maxEffortLevel` setting.** Removing it, or setting it to `max`, lifts this cap.
* **A per-role limit.** An organization admin has to raise it to `high` or above, and Rafael then restarts Claude Code.

He finds no `maxEffortLevel` in his settings, so he asks his admin about the role limit. After the change and a restart, he runs `/effort status` again and looks for plain `Effort level: auto`.